**Options for blocking a host at the self-hosted Agent Proxy?**

To keep Claude Code sessions away from a host, you have two approaches at the proxy:

1. **Use a request hook** that blocks requests to the host.
2. **Leave the host unallowed.** Confirm that no Claude Tag bundle allows it and that no directly added connector or domain allows it either. Read the wildcard entries carefully, because a wildcard that covers the host counts as allowing it.

Whichever you choose, your runners also need to stay under the runner egress rule. The second approach has a gap: some hosts, such as the Anthropic hosts allowed by default, are reachable without any bundle. A request hook can block those default hosts in sessions with or without a bundle.